**Where do I get the public keys for Claude Code self-hosted session tokens? Do I need an API key, and must I fetch on every request?**

Anthropic publishes the verification keys at this endpoint, which is public and needs no authentication:

```text
https://api.anthropic.com/v1/code/.well-known/jwks.json
```

It returns a standard JSON Web Key Set (JWKS), which your service uses to check the signature on `CLAUDE_CODE_SESSION_ACCESS_TOKEN`. Fetching on every request is unnecessary. The response carries `Cache-Control: public, max-age=300`, so you can safely cache the key set and refetch it every five minutes. These tokens belong to Claude Code self-hosted environments, which are in public beta on Team and Enterprise plans.